One thinking configuration can serve four Claude models that have thinking off by default: `thinking: {"type": "adaptive"}` works on Claude Opus 4.8 (`claude-opus-4-8`), Claude Opus 4.7 (`claude-opus-4-7`), Claude Opus 4.6 (`claude-opus-4-6`), and Claude Sonnet 4.6 (`claude-sonnet-4-6`). A token budget covers only half of them. Sending `type: enabled` with `budget_tokens` to Opus 4.7 or Opus 4.8 produces a 400 error from the Claude API, because those two are adaptive-only. The models that take either adaptive thinking or this legacy manual extended thinking are Opus 4.6 and Sonnet 4.6.